Daniel answers support tickets for an analytics platform. A customer set their own encryption key an hour ago and asks whether it is in use yet. He needs to read the state correctly before he replies.

The Claude API's Google-managed data controls, in beta for Claude on Google Cloud's Agent Platform, report a status `type` per region under `cmek.status`, where `cmek` is the customer-managed encryption key control. There are five values:

- `not_configured`: no key is set for the region.
- `pending`: the region is validating the key, or the key has passed validation but the region hasn't started applying it.
- `active`: the key passed validation and the region applies it.
- `failed`: validation retries stopped before the key passed.
- `suspended`: Anthropic has withdrawn or paused its approval.

Daniel reads it with `GET /v1/user_profiles/{user_profile_id}/providers/google/data_controls` and the header `anthropic-beta: google-managed-data-controls-2026-09-01`. Only `active` confirms that the configured key is applied.